One global find-and-replace broke the build of a spreadsheet-analysis backend. Its developer had updated to the latest version of the Claude Go SDK, learned that a container field name lost its trailing letter, and rewrote every `OfContainers` in the repository as `OfContainer`. Some files compiled afterward and others did not.

The rename is narrower than that edit assumed. In the latest Go SDK, `OfContainers` becomes `OfContainer` only in the beta unions. `MessageCreateParamsContainerUnion` is left alone and still exposes `OfContainers`.

To repair the code, the developer restores `OfContainers` wherever the union is `MessageCreateParamsContainerUnion` and leaves `OfContainer` on the beta unions. The SDK release matters as well: older v2 versions keep the `s` in the beta unions, so a project pinned to one of those uses `OfContainers` in both places.